**Describing a tool to the LLM during MCP sampling**

To tell the client's model what a tool is called, what it does and what input it takes, an MCP server writes three fields: `name`, `description` and `inputSchema`. A weather lookup that requires a string `city` is written this way:

```json
{"name": "get_weather", "description": "Get current weather for a city", "inputSchema": {"type": "object", "properties": {"city": {"type": "string", "description": "City name"}}, "required": ["city"]}}
```

The object goes into the `tools` array of `sampling/createMessage`, the request a server uses to get an LLM generation through the client, and it is allowed only for clients with the `sampling.tools` capability. Protocol version `2026-07-28` marks sampling as deprecated; new implementations SHOULD NOT use it.